**Q: We have an Enterprise Admin API key, so I assumed our CI could push a new build to any plugin in our Claude Enterprise organization. Is that right?**

Not any plugin. The Plugins API endpoint `POST /v1/organizations/plugins/{plugin_id}/versions` adds a version only to an organization-owned plugin that sits in a `manual` marketplace. With the `write:plugins` scope on your key, a successful call returns the new version object.

Two kinds of plugin are refused. A plugin owned by an individual member returns `403`. A plugin in a marketplace synchronized from Git returns `400`, and the way to update it is to change the repository instead. Your CI job can retrieve the plugin first and look at its `owner`, which reads `{ "type": "organization" }` for an organization-owned plugin.